Thinking titles are short titles that Claude Opus 5.6 can stream to say what it's working on. They are requested with this display setting:

```text
display: "titles"
```

An application can use the titles to show progress in its interface. The titles take the place of the thinking summary, so they are delivered instead of it. Thinking titles are in beta on Claude 4 and later models.